**Getting a pipeline summary every Monday**

A sales team that wants its pipeline summarized in Slack each Monday can arrange it with a single message that states the schedule and the contents, in a channel that has the required Go-to-market connection:

```text
@Claude every Monday at 9am, post a pipeline digest: deals that moved stage last week, deals stalled more than two weeks, and renewals due in the next 30 days.
```

Claude Tag treats this as standing, scheduled work: a weekly pipeline digest for the team channel.